A finance team lead noticed that a forecast workbook had changed after a colleague used Claude in Excel, and she asked IT what the assistant had actually done to the file. The IT analyst had been comparing saved copies by hand.

Her company is a Claude Enterprise organization that sends Office agents telemetry to its own OpenTelemetry collector, an option also open to Amazon Bedrock, Google Vertex AI and gateway deployments. The span to read is `agent.tool_execution`, the primary record of the actions the model took against the Office document. A span is one timed unit of work in a trace. Office agents emit one `agent.tool_execution` span per tool call, with SpanKind INTERNAL. Each sits as a child of the `agent.stream` span, which represents one API call to Claude. Listing these spans by timestamp shows the analyst every tool call.